**Q: Claude Code is calling one of my permission rules an invalid setting, but that rule has sat there for ages without complaint. What changed?**

Look for text after the closing parenthesis, as in `Bash(ls) x`. Rules written that way never matched anything, and Claude Code used to ignore them silently. Version 2.1.260 (September 3, 2026) changed them to be reported as invalid settings, so the error points at a rule that was never working.

Backslash paths that contain parentheses are another thing to check. In a rule such as `Edit(C:\dir\(name)\**)`, the `\(` is read as an escaped parenthesis rather than a path separator. Claude Code 2.1.260 improved the settings error for such rules so that it suggests an unambiguous spelling.